Tom, an IT technician, has just received a new admin credential and wants a quick check from his terminal that it can read the company's project label names in Claude. He doesn't want to install a library for one test.

A single curl request to the List Project Tag Keys endpoint of the Claude Admin API does the job:

```bash
curl https://api.anthropic.com/v1/organizations/apps/project_tag_keys \
    -H 'anthropic-version: 2026-10-21' \
    -H 'anthropic-beta: ce-project-tags-2026-10-09' \
    -H "Authorization: Bearer $ANTHROPIC_API_KEY"
```

`ANTHROPIC_API_KEY` holds an organization-level Admin API key with the `read:project_tags` scope. The `anthropic-beta` header is required, and leaving it out returns `404`. A successful `200` response lists tag keys newest first in `data`, 20 per page by default. The Admin API for project tags is in beta for eligible Claude Enterprise organizations, and an organization without access also receives `404`.